**Until plateau, one round at a time, or N rounds**

These are the three options that `/claude-api hillclimb` presents before it starts improving a Claude-powered app against a fixed eval:

- **Until plateau**, the recommended default, continues until the target metric flattens or a guardrail metric (one that must hold) regresses outside noise, and then reports.
- **One round at a time** proposes, runs, reports and asks again, which suits steering each change.
- **N rounds** runs a number the user types, reports, and asks whether to continue.

The selection is both the stopping condition and the check-in cadence. Between check-ins the loop runs autonomously.